**How to add or change a Tax or VAT ID on an existing paid Claude account**

Use these steps when you already have a paid Claude subscription and need to enter a Tax or VAT (value-added tax) ID for the first time, or correct the one you gave earlier. The ID is edited together with your payment details, in the payment update form.

1. Log in to your Claude account.
2. In the lower left corner, click your initials or name and choose "Settings" from the menu.
3. Open Settings > Billing.
4. Find your payment method and click the "Update" button beside it.
5. Look in the payment update form for the Tax or VAT ID field.
6. Type the new ID or edit the existing one.
7. Save your changes.

**Putting a company name on invoices.** A business that uses an individual paid Claude account may want invoices addressed to a name other than the one tied to its payment method. While adding or updating the payment method in Settings > Billing, check the box labeled "Use a different name on invoices" and enter the company name in the "Bill to" field.

**What the change affects.** Edits to billing details apply from future billing cycles onward. Invoices that have already been completed stay as they were issued, because they cannot be updated retroactively.